**Q: Before I budget time for this: if I adopt Anthropic's Swift package for Apple's Foundation Models framework, am I right that the package takes care of streaming and tool calls for me?**

You are. Anthropic says its Swift package, announced June 8, 2026 to let apps call Claude through Apple's Foundation Models framework, handles three things: streaming, tool calls and structured responses, all delivered back into the app's SwiftUI view. The developer's part, as Anthropic describes it, is to add the package to the project, sign in with an Anthropic API key, and pass typed outputs from Apple's on-device pass into a Claude request.